**Worked example: reading a Google identity token before writing an Anthropic federation rule**

A developer is setting up Workload Identity Federation (WIF), the mechanism by which a Google Cloud workload swaps a Google-signed identity token for a short-lived Claude API access token. A federation rule on the Anthropic side matches claims in that token, so she wants to see the claims first. She prints a token with the gcloud CLI:

```bash
gcloud auth print-identity-token \
  --audiences="https://api.anthropic.com" \
  --include-email
```

Decoded, the payload has this shape:

```json
{
  "iss": "https://accounts.google.com",
  "aud": "https://api.anthropic.com",
  "sub": "104892...",
  "azp": "104892...",
  "email": "inference-worker@my-project.iam.gserviceaccount.com",
  "email_verified": true,
  "exp": 1775527120
}
```

Seven claims are present: `iss`, `aud`, `sub`, `azp`, `email`, `email_verified`, and `exp`.

She starts with `iss`. The value `https://accounts.google.com` identifies Google as the issuer. Anthropic can validate tokens from this issuer directly through standard OpenID Connect (OIDC) discovery, which means she has nothing extra to configure in Google Cloud for validation.

Next is `aud`, which holds the audience she passed through `--audiences`.

The two claims that identify the workload come last. The number in `sub` is the opaque unique ID of the Google service account, and `email` is that account's address in readable form. She writes her federation rule to match both claims. Google never reuses the numeric ID, so pinning `sub` keeps the rule safe if the account is deleted and a new one is later created with the same email.